When a part to be quoted lacks a current routing, the `quote-build` skill of Claude for Manufacturing draws on shop-floor numbers in its hours ladder. For each class of machine, such as saws, 3-axis mills or lathes, onboarding asks for work centers, cell, setup hours and tool-change minutes, and whether each number was measured or is a best guess, stored as `measured` or `assumed`. Best guesses remain in use and are called out if they cause a variance. Anthropic's plugin calls this set machining data.